Marek's Claude Code plugin declares `{ "name": "secrets-vault", "version": "~2.1.0" }` in its `plugin.json`. He has a rough working copy of `secrets-vault` on his laptop with no version number in its manifest, and he's about to type in a fake `2.1.0` so that testing won't complain.

He doesn't need to. When he starts Claude Code with `--plugin-dir` pointing at both plugins, the version constraint (the semantic-version range `~2.1.0`) isn't checked against the local copy, so that copy's `plugin.json` can go without a `version` field.

```bash
claude --plugin-dir ./secrets-vault --plugin-dir ./my-plugin
```

If his dependency entry also named a marketplace, through the `marketplace` field or the `name@marketplace` string form, it would still match the local copy, provided he runs Claude Code v2.1.242 or later.